**Where validation belongs and when a helper is too much**

User input and external APIs are system boundaries, and those are the places to validate. Inside them, internal code and framework guarantees deserve trust, so fallbacks and error handlers for impossible scenarios are unneeded. Likewise, an operation performed once needs no utility or abstraction, and imagined future requirements shouldn't shape the design; the least complexity that completes today's task is correct. For Claude Opus 4.5 and Claude Opus 4.6, which tend to overengineer, Anthropic's sample prompt spells out these points as its Defensive coding and Abstractions rules.